**Writing an internal runbook. Who can turn on HIPAA readiness in the Claude Console, which page do they open, and what's the rollback step?**

An organization admin with the HIPAA management permission does it. They open the Data privacy page (`platform.claude.com/data-controls/privacy`) and use the **HIPAA compliance** card. If that address opens a different page, the card is on that page. If the page has a dropdown menu at the top and the card isn't showing, they select **Organization** from it. Someone in an eligible organization who can't open the page or find the option should ask an organization admin to complete the steps.

Your runbook can't include a rollback step. After HIPAA readiness is enabled for an organization, the configuration is permanent, and an administrator can't disable it.